The stdio transport in the Model Context Protocol (MCP), specification version 2026-07-28, has no per-request stream that a client could close. For that reason, a client that wants to cancel a request on stdio MUST send a `notifications/cancelled` notification referencing the request's ID:

```json
{
  "jsonrpc": "2.0",
  "method": "notifications/cancelled",
  "params": {
    "requestId": "123",
    "reason": "User requested cancellation"
  }
}
```

The `reason` string is optional.